A team deploying to more than one cloud can reuse a single model ID nearly everywhere. The Claude API, where all customers have access, accepts it, and so do Claude Platform on AWS, Claude in Microsoft Foundry, and both the Anthropic managed and Google managed forms of Claude Models on Google Cloud. That ID is `claude-fable-5-2`, for Claude Fable 5.2. Only Amazon Bedrock, which also offers the model, calls for an inference profile ID in its place.